Grading rules for a Claude meeting-notes summariser live in a helper file next to the eval script, and the developer assumes that any edit to the helper will be noticed. With the Claude API skill's `runner-scaffold.mjs`, that depends on a list.

When the user runs the scaffold with `--approve-harness`, its harness-integrity gate records a sha over three things: the runner file, any lockfile beside it or in the directory it is run from, and the files named in `_state.json.harness_paths`. Nothing else is digested. `node_modules/` is outside the sha, and so is every file absent from `harness_paths`, including a helper that happens to share the runner's folder. For the gate to detect changes to the grading helper, the helper has to appear in `harness_paths`. Passing `--approve-harness` is left to the user, never an AI agent.